**I verified the offline Claude Desktop `.deb` with `gpg` and got a warning that the key isn't certified with a trusted signature. Did verification fail?**

That warning can be ignored. When you verify the offline Linux package of Claude Desktop on third-party (3P) with `gpg --assert-signer` and `--verify`, what decides the result is whether `gpg` prints both of these lines:

```text
gpg: Good signature from "Anthropic Claude Code Release Signing <security@anthropic.com>" [unknown]
gpg: asserted signer '31DDDE24DDFAB679F42D7BD2BAA929FF1A7ECACE'
```

Go on only with both lines present; one of them alone isn't enough. A different message does require you to halt: if `gpg` says that the key is revoked or expired, stop and don't continue with the install.